`cancel_eval` and `delete_file` belong to the Woodstitch plugin, listed in the Claude marketplace as Woodstitch — Human TTS & Voice AI Evals, through which paid human listeners judge text-to-speech audio blind. The `cancel_eval` tool stops a study. The `delete_file` tool deletes an uploaded file. The plugin's listing names both among the tools that act on the user's account.